**Q: My users come back to the same piece of work several times and expect earlier files and discussion to still be there. Is that something Claude Managed Agents handles?**

Yes, that is one of the workloads it is best for. Claude Managed Agents (beta) has stateful sessions. A session is a running agent instance, and it keeps a persistent filesystem and conversation history across multiple interactions.

It is also suited to long-running execution: tasks that take minutes or hours and involve multiple tool calls. Sessions resume cleanly after pauses, with history, sandbox state and outputs stored server-side.

Statefulness has a consequence. Managed Agents isn't eligible for Zero Data Retention (ZDR), apart from self-hosted Managed Agents under Legacy ZDR, and transcripts remain until you delete them.